**Q: I met a customer last week but never logged it, so the deal looks stale in HubSpot. Will the small-business plugin's cleanup notice, and how does it fix it?**

The last-activity check in `crm-autopilot`, a skill in Anthropic's small-business plugin, is meant for this case. It compares the deal's `notes_last_updated` field with the most recent real interaction. The deal is flagged when an email thread or calendar event from the last 14 days, involving one of the deal's contacts, is newer than `notes_last_updated`. The skill tells Claude to offer to log the missing activity and not to mark the deal itself, because logging the activity updates `notes_last_updated` automatically.